Claude Managed Agents can be reached through four routes: the first-party Claude API, Amazon Bedrock, Claude Platform on AWS, and Claude Models on Google Cloud (Anthropic managed). The product runs agent sessions in managed cloud sandboxes, and its Agents, Sessions, and Environments APIs are in beta. Among those four routes, Amazon Bedrock is the one that a partner operates.